A domain entry in Claude Tag (Claude in Slack) allows one hostname for the channels its bundle applies to, and it has to match the exact host of the request. The wildcard `*.example.com` doesn't cover `example.com` itself, and `www.example.com` is a different host from `example.com`. A request can also move: when a page redirects, or loads from a CDN or a sign-in host, that other host must be allowed too. Claude names the host it was blocked on.